Three bug tickets landed on a locksmith-training app after it began having the Claude API retry declined Claude Opus 5.5 requests on other models. The feature is server-side fallback (beta), and the tickets match three of its problem types.

A request didn't fall back. Only a safety classifier refusal triggers a retry, and the request must include `fallbacks`; the beta header alone does nothing. A refusal in an excluded category stands.

An unexpected model responded. With `"default"`, the refusal's category selects the model, and Anthropic can change that routing. A list names the models explicitly.

The `fallbacks` field returned a 400 error. A list holds 1–3 entries, and an entry takes only `model`, `max_tokens`, `thinking`, `output_config` and `speed`. `"default"` works with `server-side-fallback-2026-07-01` but returns a 400 error with `server-side-fallback-2026-06-01`. Any other `server-side-fallback` beta makes `fallbacks` return a 400 error.